**Testing a layout on a folding phone**

Amara builds a recipe app for iOS and wants to see how her ingredient list looks when a folding iPhone is shut, partly open and fully open. She does her coding in the Code part of Claude Desktop and would like to check all three states there.

The iOS Simulator pane in Code fits. Claude Desktop v6.6395.0 (2026-11-17) added iPhone Duo support to that pane. A developer can test an app on an iPhone Duo simulator and fold it closed, half open, or open.

Two conditions came with the release. The feature requires Xcode 27.1 or later, so Amara checks her Xcode version and updates if it is older. It also was not yet available in third-party deployments, so a developer whose company runs Claude Desktop that way didn't get it in this release.